**Am I right that listing apps in the Zoom marketplace takes the admin read scope rather than the ordinary one?**

Yes. In the classic OAuth scope reference that ships with the Zoom plugin in anthropics/knowledge-work-plugins, List apps appears under `marketplace_app:read:admin` and not under `marketplace_app:read`. The admin scope is described as "View marketplace app information for the account". It covers the same five APIs as `marketplace_app:read`: getting information about an app, getting a user's app requests, validating an app manifest, exporting an app manifest from an existing app, and getting webhook logs. It then adds two more, List apps and Get an app's user requests, for a total of seven. Watch the similar names: "Get a user's app requests" is in both scopes, while "Get an app's user requests" is only in the admin one.